Searching the environment of his launch script, a developer at a seed-catalog company finds a work ID, a session ID and an environment ID, but no per-session credential for his plant-description agent's container.

He is looking in the wrong place. In Claude Managed Agents (beta), the secret that Anthropic issues for a session is a field on the claimed work item. A script called by `ant beta:worker poll --on-work` receives the work item as JSON on standard input and reads its `secret` field:

```bash
ANTHROPIC_WORK_SECRET="$(jq -r '.secret // empty')"
```

If he later claims work with the Python, TypeScript, or Go SDK poller, the value sits in the `secret` field (Go: `Secret`) of each item the poller yields. A work item can carry a secret but does not always have one, and a Python launcher allows for that:

```python
"ANTHROPIC_WORK_SECRET": work.secret or "",
```